**Reference `SessionStore` adapters (Claude Agent SDK for TypeScript)**

`S3SessionStore`, `RedisSessionStore` and `PostgresSessionStore` are the three reference implementations of `SessionStore`, the interface that the Claude Agent SDK for TypeScript uses to keep session transcripts in an external backend. They sit under `examples/session-stores/` in the SDK's repository, at `s3/src/S3SessionStore.ts`, `redis/src/RedisSessionStore.ts` and `postgres/src/PostgresSessionStore.ts`. An instance of any of them goes into `query()` through the `sessionStore` option:

```typescript
query({ prompt: 'Hello!', options: { sessionStore: store } })
```

The adapters are reference code meant to be copied into a project. They are not published to npm and are not maintained as production code.